eve is described in Vercel's Claude Marketplace listing as the open source framework for building frontier agents in plain English and TypeScript. To start building eve agents with Claude, a user runs this command:

```
npx skills add vercel/eve
```

The listing adds that the resulting agents can be shipped to production in seconds with Vercel.